**Worked example: three items in a clinic's review queue**

Suppose a clinic using the Claude for Law School Clinics plugin (`legal-clinic`) from Anthropic's claude-for-legal repository has chosen the formal review queue, so the supervisor-review-queue skill is active. Three student items sit in `references/review-queue.yaml`. Each entry records an id, a type (intake, draft, memo, status or client-letter), the client, the student, a submitted timestamp, flags with a rule and detail, a content_path and a status. All three are `pending`; the other possible statuses are `approved`, `edited-approved` and `returned`.

The professor first runs `/legal-clinic:supervisor-review-queue` with no arguments, which lists what is waiting by urgency and by student.

**Q-003 needs no changes.** The professor approves it, its status becomes approved, and the student is notified.

```
/legal-clinic:supervisor-review-queue --approve Q-003
```

**Q-004 has a problem the student should fix.** It goes back with a note, and the student revises and resubmits.

```
/legal-clinic:supervisor-review-queue --return Q-004 "Check the service requirement — local rules changed"
```

**Q-001 needs the professor's edits.**

```
/legal-clinic:supervisor-review-queue --edit Q-001
```

The professor edits inline, and that edited text is the approved version. The log preserves the original so the student can see the diff, which the skill calls a teaching moment.

Over time such actions form patterns, and the skill treats them as teaching data. If the author of Q-004 keeps missing the service requirement, that pattern in returns calls for a coaching conversation. If the professor's edits show that everyone's demand letters are too long, that pattern calls for a `/ramp` update for the next semester.